An executive assistant, Farah, wants her browser-based calendar check to start by itself at a set time. She also tends to close her laptop when she leaves, and wonders whether the job would still run.

The workflow uses Claude in Chrome, the extension that lets Claude read and operate web pages, and the schedule is set in Claude Desktop. Farah opens Claude Desktop and sets up a scheduled task. She enters her calendar-prep prompt, adds a line asking Claude to use Claude in Chrome, and sets the task to require her computer.

The task works only while the computer is awake, with both Claude Desktop and Chrome open. If Farah's laptop is asleep or either app is closed, it won't work, so she picks a time when the machine is awake and leaves both apps running.